`claude-managed-agents` is the value of `request.model` in a Safety Case Transcript when the message came from a Claude Managed Agents session. Transcripts are the readable message copies in Enterprise Frontier Safeguards (beta), and these ones differ from the rest. `request.metadata.user_id` holds the session's ID, in the form `sesn_...`, and not your own user ID. `response` is `null`. `request.messages` contains placeholder text whose wording can change, so don't parse it.